Producers at a documentary studio want background packets sooner. Their developer lists two moves, giving the research agent the ability to start helpers and then telling it that time matters with a running clock, and needs to know what each one buys.

Anthropic measured both with Claude Opus 5.5 at `medium` effort. On the DRACO deep-research benchmark, the team setup alone finished the typical task in about half a single agent's time and scored 3.3 points lower (95% interval 2.1 to 4.6 lower). Adding the sentence and a clock such as `[elapsed 252s]` to the team saved another 17% of time and 20% of cost, for 1.6 points (95% interval 0.3 to 2.8 lower).

On Humanity's Last Exam, the team's typical time moved 3% or less, with no clear score change. The lead rarely started helpers, so these results mostly reflect it working alone.